**Halfway through a conversation my app discovers a tool it didn't know about. Sometimes an existing tool's schema changes too. How do I tell Claude without breaking its earlier thinking?**

Both cases have the same answer where the beta header `inline-tools-2026-09-15` is available: define the tool in a `tool_addition` block of a system message appended to the conversation.

On a platform without that header, there is a route for a newly learned tool. Add it to the end of `tools` with `defer_loading: true`. That addition isn't a change for the prefix check, which on Claude models with preserved thinking fails when content before a thinking block has changed. Then offer the tool by name in a `tool_addition` block, sending the beta header `mid-conversation-tool-changes-2026-07-01`.